**Is `source` on `anthropic_rbac_role` a two-way switch? Not `built_in` means `custom`?**

Don't rely on that. In the Anthropic Terraform provider, the `anthropic_rbac_role` data source has a read-only `source` attribute that tells you whether the RBAC (role-based access control) Role is built-in or custom. It does so through two nested attributes, `source.built_in` and `source.custom`. The schema warns that the set may grow: "More values of `type` may be added, so do not treat every role that is not `built_in` as `custom`." If your configuration needs to know that a role is custom, check `source.custom` itself rather than inferring it from the absence of `source.built_in`.